**Q: Can I delete scratch files when I run `/clear` in Claude Code, but keep them when I just quit?**

Yes. The `SessionEnd` event accepts a matcher on the reason the session ended, and the reason `clear` is set when you run `/clear`. This hook removes temporary files in that case only:

```json
{
  "hooks": {
    "SessionEnd": [
      {
        "matcher": "clear",
        "hooks": [
          {
            "type": "command",
            "command": "rm -f /tmp/claude-scratch-*.txt"
          }
        ]
      }
    ]
  }
}
```

On a normal exit the hook doesn't fire, so your files stay in place. The other reasons `SessionEnd` can match are `resume`, `logout`, `prompt_input_exit` and `other`. If you dropped the matcher, Claude Code would run the cleanup at every session end.